A retired accountant managing his own savings reads an agent's summary that says only total sales grew. He suspects one region surged, another shrank, and a single buyer may account for much of the business.

The `edgartools-sec-data` skill, part of the Research Desk workshop in Anthropic's anthropics/cwc-workshops repository, sets reporting rules for this, on the view that consolidated revenue hides the story. An agent following it reports segment and geography revenue alongside the consolidated figure. It also calls out two things. The first is any region or segment that moved more than about 20% year over year. The second is any customer-concentration disclosure, which filings usually phrase as "one customer accounted for X% of revenue".

Under those rules, a large regional swing or heavy reliance on one customer appears in the report next to the company-wide total.